An orchestra's operations team has a long conversation open with Claude in Slack about tour logistics. While it is under way, a developer removes the touring toolset from the channel and wonders whether the ongoing conversation notices.

It is told. The toolset is a Claude Tag Bundle, a named set of access with optional instructions, and its attachment to the channel is a Bundle target. When the target is deleted through the Claude Tag API (beta, Claude Enterprise organizations only), Claude Tag informs sessions running in that channel or workspace that their access changed.

The notice doesn't guarantee a clean break. A session that was already running might keep the Bundle's plugins and instructions, so Claude could go on following the touring guidance in that conversation. Separately, any other attachment, such as one on the workspace, preserves Claude's access to the Bundle.